Anthropic's git proxy sits between a Claude Managed Agents (beta) session container and GitHub. For a repository attached as a `github_repository` resource, `git pull`, `git push` and GitHub REST calls against that repository are routed through it. The proxy injects the resource's `authorization_token`, a GitHub Personal Access Token, only after the request has left the sandbox, so the token is never present where the agent's code runs.